An infrastructure lead at a manufacturer that outsources IT to HCLTech has a pointed question: if AI starts doing the provider's work, will a person still watch over the changes that could do real damage? Anthropic's October 21, 2026 announcement said yes. HCLTech would integrate Claude and Claude Code into AI Force, the platform through which it delivers IT support, code remediation, and digital employee services, and would do so with policy guardrails and exception handling. The announcement split the labor in two: "Agents handle the routine work, and HCLTech engineers oversee high-impact changes." So in the arrangement as announced, everyday tasks go to agents, while the changes the infrastructure lead worries about remain under the oversight of HCLTech's engineers.